Before a quarterly leadership meeting, a head of security at a retailer must report which security weaknesses are on record, what colleagues have written about them, and how the score has moved over time. Reco groups this kind of data under the word "posture," and its connector in the Claude marketplace includes five tools with that word in their names:

```
list_posture_issues
list_posture_checks
list_posture_entities
list_posture_issues_comments
list_posture_score_history
```

By name, they cover the issues, the checks, the entities, the comments on issues and the history of the score. Her three reporting needs correspond to `list_posture_issues`, `list_posture_issues_comments` and `list_posture_score_history`.

These tools belong to Reco's MCP server, which connects Claude directly to her Reco tenant. Posture issues are among the live security data that Reco's listing says can be queried in plain language, so she can phrase her requests as ordinary questions.